**Q: Claude calls my MCP tool twice for one upload. How do I know the second call belongs to the first? Could I key it on the bearer token?**

Use `requestState`, and keep the token out of it. In the experimental `io.modelcontextprotocol/files` extension, `requestState` is a string that your server creates and returns with the upload request on the first call. Claude sends it back unchanged on the second call, which lets you match that call to the request you issued.

Tie it to the tool name, the arguments, each upload target, and the signed-in user's ID, and record that you issued an upload request. The access token can change between the two calls, so it doesn't belong in `requestState`.